Chariot is a plugin listed in the Claude marketplace at claude.com/marketplace/plugins/chariot. Its tagline is "Manage your nonprofit's DAF donations and deposits", and it lets a nonprofit manage its gift processing directly from Claude. The plugin works with the organization's Chariot account, which the user connects in order to handle donation records and read deposits in a conversation.